**Choosing a target workspace for our own encryption key on Claude Platform. I figured the busiest one makes sense, so everything stored in it moves under our key. Any rules on which workspace to pick?**

The assumption about stored data is off. Attaching a customer-managed encryption key (CMEK) doesn't pull in what a workspace already contains; that existing data stays under Anthropic's key. Your busiest workspace would keep its current contents on Anthropic's key even after you attach yours.

One requirement and one recommendation apply. The requirement is that the workspace retains data. The recommendation is to use a new workspace, precisely because existing data doesn't move to your key. Settle the choice before calling the Admin API, since attaching a key to a workspace can't be undone.